**Breadth and timing together set the repair order**

On Claude API models with preserved thinking (Claude Fable 5.2 and Claude Haiku 5.5 among them), a history edit invalidates every `thinking` block after it, so a conversation that breaks early loses more reasoning than one that breaks late. An edit hitting all conversations at turn 2 is repaired ahead of one hitting 10% at turn 30. The score behind that order takes the conversations whose first-break diagnosis showed a cause's pattern and totals their `distinct_dropped_blocks`; the replay probe's per-conversation summary supplies both inputs. The score is called turns of reasoning lost.